Before any real client matter enters Anthropic's law clinic plugin, four questions need answers from the supervising attorney and the school's IT / ethics office: which data policies apply to the clinic's account tier, how client consent and disclosure work, how privileged material is handled, and which practice areas carry heightened confidentiality. Claude for Law School Clinics gathers the resulting decisions as Part 0 of its setup, before anything else is configured, in the cold-start interview run with `/legal-clinic:cold-start-interview`.